**Q: My `effortLevel` setting seemed to lose to the built-in default on Opus 4.8. Was that ever changed in Claude Code?**

Yes, in Claude Code 2.1.280. That release changed three models, Opus 4.7, Opus 4.8 and Fable 5, to stop holding their launch-default effort over a level set elsewhere. The launch default is the effort level that a model launched with. As of 2.1.280 it no longer overrides any of these on those three models:

- `/effort` used in `-p` (headless) mode or in the Agent SDK
- an `effortLevel` that comes from project settings, managed settings or `--settings`
- a per-model effort level